Restricting invitations to admins alone is the starting position on Claude Enterprise plans, whereas a new Claude Team organization lets ordinary members invite colleagues from the outset. Either position can be changed by an admin in the admin settings. An Enterprise admin turns the option on to let members invite, and a Team admin turns it off to reserve invitations for admins. The option in question is member-to-member invites.